A community-center volunteer helps newcomers who would rather speak to Claude than type. Dictation in Claude for iOS and Android turns speech into text prompts in these languages, all except English in beta: Amharic, Arabic, Armenian, Assamese, Belarusian, Bengali, Bosnian, Bulgarian, Cantonese, Catalan, Chinese (Mandarin), Croatian, Czech, Danish, Dutch, English, Estonian, Finnish, French, Galician, German, Greek, Gujarati, Hebrew, Hindi, Hungarian, Indonesian, Italian, Japanese, Kannada, Kazakh, Korean, Latvian, Lithuanian, Macedonian, Malay, Malayalam, Marathi, Norwegian, Persian, Polish, Portuguese, Punjabi, Romanian, Russian, Serbian, Slovak, Slovenian, Spanish, Swahili, Swedish, Tagalog, Tamil, Telugu, Thai, Turkish, Ukrainian, Urdu, Uzbek, and Vietnamese. Each visitor selects a language on first use, or later in Settings under "Voice and dictation."